**I'm new to administering Claude Tag and keep hitting "Couldn't load Claude's access" in the settings. What should I try before I bother support?**

The steps are the same for that message and for "Couldn't load Slack scopes", since both are one failure at `claude.ai/admin-settings/claude-tag`:

1. Reload the page, or select **Retry**. The usual outcome is that the page's settings or the tab's list then render.
2. If the error persists across reloads, check `status.anthropic.com` for an active incident and try again in a few minutes.
3. If it continues and no incident is posted, contact Anthropic support at `support.claude.com` and include the time it occurred.